A farm cooperative's crop-price digest is moving to a different Claude Platform workspace. Its developer wants to repoint his saved login, and he expects that changing one setting will be the whole job.

In Anthropic's `ant` CLI, a saved login is a profile, and `ant profile set` edits its config keys, such as `workspace_id`, `base_url` and `organization_id`. The edit has two limits. It works only on an existing profile and never creates one. It also does not rebind credentials that were already issued, so his current token remains tied to the old workspace.

The move therefore takes two commands, the edit and a fresh login under the same profile:

```sh
ant profile set workspace_id wrkspc_01... --profile crops
ant auth login --profile crops
```

The second command mints a token for the new target.